**Q: "Brand protection" and "Enforcement posture" in the ip-legal profile are just two names for the same setting, aren't they?**

They are distinct sections. In the map that `/ip-legal:customize` shows for the ip-legal plugin in Anthropic's claude-for-legal repository, Brand protection covers your enforcement posture on three kinds of matter: marketplace takedowns, domain squatters, and parody / fair use calls. Enforcement posture is about the choice of response, meaning when to send a cease-and-desist letter (C&D) versus a cure letter versus a suit, along with escalation triggers by infringement type. A change to how you treat domain squatters is therefore a Brand protection edit, while a rule on when a cure letter is preferred to a C&D sits under Enforcement posture.